Existing discounts need attention ahead of any setup work for Claude Models on Google Cloud (Anthropic managed), the Claude API that Anthropic operates and that you reach through your Google Cloud project. A discount can't be applied to usage that is already in the past. If your company has one, contact your account representative before the first step, which is the Google Cloud Marketplace subscription. Either your Anthropic representative or your Google Cloud representative is the right person to ask.